**Q: I'm writing a parser for the legacy Claude Enterprise token usage report. What does the outermost layer of the response contain?**

A successful (200) response from the Claude API's `GET /v1/organizations/analytics/usage_report` is a JSON object with five top-level fields:

- `data`: the array of time buckets, oldest first.
- `data_refreshed_at`: the timestamp of the newest data refresh that the request reads, or null.
- `has_more`: a boolean telling you whether another page exists.
- `next_page`: the cursor for that page, or null when `has_more` is false.
- `organization_id`: the ID of the organization.

Calling it takes a Claude Enterprise plan and an API key with the `read:analytics` scope. New integrations belong on `GET /v1/organizations/analytics/usage`.